A live sports-commentary app in Java shows Claude's text as it arrives and also handles some raw JSON values. The developer added `import com.anthropic.core.*;`, which fixed the JSON errors, but the compiler still reports that the streaming response class is unknown.

The Anthropic Java SDK places these utility types under the `com.anthropic.core` prefix, though not all at the same depth. `JsonValue`, `JsonField` and `JsonSchemaLocalValidation` are directly in `com.anthropic.core`. `StreamResponse` has the full name `com.anthropic.core.http.StreamResponse`, so it needs an import of its own.

```java
import com.anthropic.core.JsonValue;
import com.anthropic.core.JsonField;
import com.anthropic.core.JsonSchemaLocalValidation;
import com.anthropic.core.http.StreamResponse;
```

The wildcard missed `StreamResponse` because Java wildcard imports cover only one package and skip the `http` subpackage. Adding the last line clears the commentary app's remaining error.